A wait of almost two years for an agency to deliver a brand book, the document that sets out a brand's guidelines, left teams in several time zones with only a logo and a name to work from. They worked around the clock, "desperately trying to maintain some thread of consistency." The account comes from Chelsey Susin Kantor, speaking about the company where she previously worked. She is a co-founder of brand.ai, the Claude-powered brand management company profiled in an Anthropic case study.